**`output_config.effort` as the fallback after a summary**

The top-level `output_config.effort` of a Claude Messages API request governs turns after on-demand compaction (beta, header `compact-2026-09-04`) has summarized the `role: "system"` message that set a per-message effort level. That earlier level isn't carried over by the `compaction` block. Where the request has no top-level value, the model's default applies. The fallback lasts until a later message sets a level. Restating the level in a `role: "system"` message right after the next new `user` turn, and keeping that message in the history, preserves it.